**The `compact_20260112` edit**

`compact_20260112` is the edit type that turns on autocompaction, the Claude API's server-side summarizing of long conversations (beta). Anthropic's May 13, 2026 article "Best practices for computer and browser use with Claude" shows the minimal call, which relies on API defaults:

```python
response = client.beta.messages.create(
    model="claude-opus-4-7",
    max_tokens=16000,
    betas=["compact-2026-01-12", "computer-use-2025-11-24"],
    context_management={"edits": [{"type": "compact_20260112"}]},
    messages=[...],
    tools=[...],
)
```

The customized version adds two keys to the edit: `"trigger": {"type": "input_tokens", "value": 150_000}` and `"instructions": COMPACT_PROMPT`, where `COMPACT_PROMPT` holds a custom summarization prompt.